A job applicant has an interview at a company that makes programming tools and expects to be asked what the business is for and how long it has been around. The company is JetBrains, a leader in integrated development environments (IDEs). According to Anthropic's customer case study, JetBrains has helped developers work efficiently since 2000. Its mission is to make the development process more productive and enjoyable, and it pursues that by creating tools that understand developers' work and how they write code. The applicant can link this mission to the company's AI work: when large language models and generative AI emerged, JetBrains saw an opportunity to transform its approach, and it uses Claude in Amazon Bedrock for its AI-enhanced development tools, including the Junie coding agent.